**Multi-cloud rollout: same refusal handling everywhere?**

*We stream from the Messages API through Microsoft Foundry today and are adding Amazon Bedrock and Google Cloud. Does each need the refusal check? And what about Managed Agents there?*

For the Messages API, yes. Streaming refusals, where a safety classifier stops a response and the stream ends with `stop_reason` `"refusal"`, are available for all models on these platforms:

* Amazon Bedrock
* Amazon Bedrock (bedrock-runtime)
* Claude Models on Google Cloud (Anthropic managed)
* Claude Models on Google Cloud (Google managed)
* Microsoft Foundry

Check the stop reason at the end of the stream on each one.

Managed Agents isn't listed for streaming refusals on any of those five. It's listed, in beta and for all models, on the Claude API and Claude Platform on AWS.